**Briefing: the Zoho Projects connector in the Claude marketplace**

*What it is.* Zoho Projects is an MCP connector, a link that gives an AI assistant a set of tools for working with an outside service through the Model Context Protocol (MCP). It is listed in Anthropic's Claude marketplace at claude.com/marketplace/plugins/zohoprojects, where its purpose is summarized in one line: "Control Zoho Projects data and task operations through MCP tools." A user adds it from that listing by selecting "Add to Claude".

*How people use it.* According to the listing, the connector lets AI assistants interact with four kinds of Zoho Projects content using natural language: projects, tasks, milestones and timesheets. A person phrases a request in ordinary words, and the assistant works with those items through the connector.

*What it can look up.* The listing names four retrieval abilities. The connector can:

- retrieve project data
- track progress
- identify tasks and milestones
- access time-tracking information

*Which tools it provides.* The Zoho Projects MCP connector comes with four tools, and every name begins with the prefix `ZohoMCP_`:

- `ZohoMCP_executeTool`
- `ZohoMCP_getFeatures`
- `ZohoMCP_getSchema`
- `ZohoMCP_listTools`

None of the four tool names refers to a project, task, milestone or timesheet, even though those are the items that the connector is described as handling.